**We're on Claude Enterprise, but can we run Claude through our own cloud account instead of Anthropic's hosting?**

Yes. The alternative to Claude Enterprise is Claude Desktop on a third-party provider, usually shortened to Claude Desktop on 3P. On Claude Enterprise, Anthropic hosts the models and stores your conversation history. In Claude Desktop on 3P, the desktop app routes all model inference through a provider that your organization configures, so prompts and responses go through that provider.

You have four choices of provider: Amazon Bedrock, Google Cloud's Agent Platform (formerly Vertex AI), Microsoft Foundry, or your organization's own LLM gateway.